The JSON Schema in `smart_classifier`, an example TypeScript listener (event-driven script) in the email-agent demo of Anthropic's claude-agent-sdk-demos repository, defines the answer it requests from Claude through `context.callAgent`. Three fields are limited by `enum`, `reasoning` is a string and `suggestedLabels` is an array of strings. Because `suggestedLabels` is missing from `required`, it is optional.

```typescript
schema: {
  type: "object",
  properties: {
    category: { type: "string", enum: ["urgent", "newsletter", "personal", "work", "spam"] },
    priority: { type: "string", enum: ["high", "normal", "low"] },
    suggestedAction: { type: "string", enum: ["archive", "star", "label", "none"] },
    reasoning: { type: "string" },
    suggestedLabels: { type: "array", items: { type: "string" } }
  },
  required: ["category", "priority", "suggestedAction", "reasoning"]
}
```